A harness that builds its tool list from a registry may emit the entries in a different sequence on each Claude API request. Thinking blocks replayed from earlier turns survive this shuffle, provided every definition stays the same. The reason lies in how the preserved-thinking prefix check, which confirms that nothing ahead of a thinking block was edited, treats the `tools` array: it matches entries by name, as a name-keyed set, and ignores their position.